**Q: Curious about the plumbing: when Claude Tag calls Stripe, at what point does our key get attached? Inside the sandbox?**

A: Outside it. For the Claude Tag Stripe connector, a component called the Agent Proxy injects the Stripe credential at the network boundary, outside the sandbox. The credential is the one an admin entered in the **Claude's secret key** field of the connect form, and it is Claude's own credential rather than a person's. The calls go to Stripe's HTTP API, with **Allowed websites** preset to `api.stripe.com`. The key itself should be a restricted one with read-only resource permissions, not your account's full secret key.